**We picked Microsoft Foundry for the Claude Office add-ins, so code execution should be on, right? It isn't working for us.**

Foundry alone doesn't guarantee it. On Microsoft Foundry, code execution needs a deployment hosted on Anthropic, and deployments hosted on Azure don't have it, so check which kind you run.

More broadly, code execution works with a Claude account. Among third-party paths it works on Foundry direct and on LLM gateways that the add-in detects as routing to Foundry or the Anthropic API, where the provider allows it. The add-in checks this when it connects and when you change models. It is not available on Amazon Bedrock or Google Cloud Vertex AI. Members of an organization that manages the add-in from the Enterprise Admin Console fall under the third-party conditions too.